**Duplicate records in the `crm-autopilot` skill**

The `crm-autopilot` skill belongs to Anthropic's small-business plugin in the anthropics/knowledge-work-plugins repository. Its gotchas reference collects the edge cases where the skill is most likely to put bad data into a CRM (customer relationship management system), and it presents each one as a pair of Good and Bad examples. Two entries explicitly concern duplicates in HubSpot, one for contacts and one for deals.

The contact problem comes from letter case. According to the reference, HubSpot dedupes on exact email match, which means `Sarah.Lin@acme.com` and `sarah.lin@acme.com` count as distinct. A search with the capitalized form can find nothing even though the owner already created the lowercase contact, and a silent duplicate then appears. The reference says this destroys the owner's trust in the skill. Claude is told always to convert an address to lowercase before looking it up, and to announce a new contact before writing it so that the owner can catch a miss.

Deals get a stricter rule. The reference describes duplicate deals as very hard to untangle in HubSpot: activity history is split between them, reporting becomes confused, and the owner usually notices weeks later when a forecast looks wrong. When no matching open deal can be resolved, Claude is instructed to ask which existing deal the activity should be logged to, or whether to skip logging for now. The instruction reads: "Ask. Never create a deal on behalf of the owner."

The two rules therefore differ in what Claude may write. A contact can be created after a lowercase search and an announcement, while a deal is never created for the owner.